Ratios between configurations, and not minutes, are how Anthropic states the time saved by the elapsed-time clock and time-matters sentence on Claude Opus 5.5 through the Claude API. The evaluation harness hosted its own search, fetch and sandbox tools, which set part of each attempt's duration, and a developer's tools will run at another speed. One caveat applies to the DRACO research benchmark. An Anthropic-internal safety check that customer requests don't have added time to every request, and it probably makes the savings there look slightly larger.